You can still build a design spec from threads, notes and screenshots in Claude Cowork when an admin manages plugins and hasn't yet made the design one available. Leave out the plugin setup and give Claude the spec-assembly prompt, which asks it to combine everything in the working folder into one spec. That prompt doesn't depend on the Design plugin or its /design-handoff skill.